**The Document library in the docx skill**

The Document library is a Python library for manipulating OOXML, the XML inside a .docx file. The docx skill in Anthropic's claude-agent-sdk-demos repository directs Claude to it for editing existing Word documents. It handles infrastructure setup automatically and works at two levels: high-level methods cover common operations, and direct access to the underlying DOM is available through the library for complex scenarios.